A sailing club's forecast bot has a wasteful habit in its first draft: every member question triggers fresh setup of the agent and of the place where it runs. The volunteer maintaining it suspects that's unnecessary.

It is. In Claude Managed Agents (beta), the agent and the environment are each created once and then reused across sessions. The environment is configured with the networking and runtimes the agent needs. A cloud one with limited networking and package managers allowed is made like this in Python:

```python
environment = client.beta.environments.create(
    name="weather-env",
    config={
        "type": "cloud",
        "networking": {"type": "limited", "allow_package_managers": True},
    },
)
```

The volunteer moves this call and `client.beta.agents.create(...)` into a one-time setup step. Per conversation, the bot only creates a session, passing `environment_id=environment.id` along with the existing agent.